**Q: Most of the maintainers at the meeting supported our MCP SEP. Is that a pass? Who even gets a vote?**

A: Support in the room does not pass it. A majority of the maintainers attending a meeting is not sufficient on its own, because a Model Context Protocol Specification Enhancement Proposal (SEP) is accepted only when more than half of the Core Maintainers vote in favor. Abstentions and absences are not counted as votes in favor.

Every current Core Maintainer is eligible to vote, and that includes Lead Maintainers. Emeritus members are not eligible. The voting record for the SEP lists the eligible voters, so you can see there who counts toward the threshold.